**Q: Scope of Claude's IP Legal plugin? Any limits?**

Anthropic lists eight areas for the IP Legal plugin for Claude:

- trademark clearance
- freedom-to-operate (FTO) triage
- cease-and-desist drafting and response
- Digital Millennium Copyright Act (DMCA) takedowns
- open source software (OSS) compliance
- intellectual property (IP) clause review
- invention intake screening
- portfolio tracking

As for limits, Anthropic says that the plugin has "loud guardrails" on anything that needs a specialist. Two of the eight areas are named as first-pass work: the FTO function is triage, and the invention intake function is screening.